**I expected MCP to hand me a skill as a zip or tarball. Which call gets the whole bundle?**

There is no such call. The Model Context Protocol (MCP) Skills Extension proposal (SEP-2640, Final status, created 2026-04-23) defines no packed or bundled retrieval form, and an Agent Skill is always retrieved as individually addressable resources.

The `uri` in a skill's entry is the full resource URI of its `SKILL.md` instruction file, which you read with `resources/read`. Supporting files are sibling resources under the same skill path, each with its own URI:

```
skill://pdf-processing/SKILL.md
skill://pdf-processing/references/FORMS.md
skill://pdf-processing/scripts/extract.py
```

Read them one at a time as they are needed. Hosts MUST NOT retrieve a skill's files ahead of need, so `SKILL.md` is fetched when the skill loads and a supporting file when it is read.